For security, the plugin-dev mcp-integration skill advises that a Claude Code plugin command pre-allow Model Context Protocol (MCP) tools individually, using full names like `"mcp__plugin_asana_asana__asana_create_task"` and `"mcp__plugin_asana_asana__asana_search_tasks"`. A wildcard form does exist, though the skill labels it "use sparingly":

```markdown
---
allowed-tools: ["mcp__plugin_asana_asana__*"]
---
```

Either form is written in the command's frontmatter, in the field named `allowed-tools`.